Lucía runs growth for an online furniture store. An engineer has just connected Claude Code to the store's PostHog data for her, and she is looking at an empty prompt, unsure what kind of request will be understood.

The listing for the PostHog plugin in the Claude plugin marketplace suggests example prompts written in natural language. They work as starting points because the plugin's tools are used through ordinary wording, and Claude handles the API calls. Four of the suggestions are:

- "What are my top errors this week?"
- "Create a feature flag for 50% of users"
- "Create an experiment to test the new checkout flow"
- "Query page views by country"

Two of these ask for information and two create something in PostHog. Since Lucía is redesigning checkout, she begins with the experiment prompt.